An agent paused on a tool call needs someone to approve or refuse it, and that person may want to read the conversation first. For Claude Managed Agents, one terminal command loads the history, keeps showing new activity, and accepts messages, interruptions and approval decisions. Those controls are unavailable when the session is archived or `terminated`, because the view is then read-only. The command is part of Anthropic's `ant` CLI and is written `ant beta:sessions connect <session-id>`.